**Q: Fresh shell, about to run `docker compose` against self-hosted Claude Managed Agents for rollback work. Any setup first?**

Up to three things. First, clear these variables, or Compose passes their values to your server, which uses them for model calls:

```bash
unset ANTHROPIC_BASE_URL ANTHROPIC_API_KEY ANTHROPIC_AUTH_TOKEN
```

Second, if the stack uses extra Compose files, list every file in `COMPOSE_FILE`, including `docker-compose.yml` and any `docker-compose.override.yml`:

```bash
export COMPOSE_FILE=docker-compose.yml:docker-compose.egress.yml
```

Third, if the stack has a custom project name, export it as `COMPOSE_PROJECT_NAME`. The `unset` command is for every stack, while the other two depend on how yours is configured. The same preparation applies when you redeploy the old release and when you turn idle cleanup back on later.